A volunteer maintainer of an open-source Node project has put off upgrading packages for a year, afraid that bumping everything at once will break the build. The claude-automation-recommender skill in Anthropic's claude-code-setup plugin has a template aimed at safe dependency updates: the dependency-updater subagent, a specialized Claude instance that runs in parallel. The skill recommends it on three signals:

- `npm outdated` has results
- `npm audit` gives warnings, pointing to security advisories
- packages are a major version behind, with significant version gaps

Its stated value speaks to the maintainer's fear: it updates dependencies incrementally, with testing. The template uses the sonnet model and the tools Read, Write, Bash and Grep.